`billing_policy` brings a header requirement with it. Any Claude API request that sends this field must also include the beta header `user-profiles-billing-2026-10-01`. The field is part of Linked billing, a beta Claude Platform OAuth feature that lets you choose on each request whether your organization or a linked customer's organization pays. A request that doesn't contain `billing_policy` has no need for the header.